# A hallway conversation about adding a second EFS offering

Priya maintains a product on Claude Platform that provides Enterprise Frontier Safeguards (EFS) to the company's own customers, known as end customers. It has one non-promptable offering. Tomás is about to add a promptable offering to the same product.

**Tomás:** The product is already non-promptable, so I assumed my feature inherits that.

**Priya:** Products aren't what gets classified. Each offering is, and its class decides who can get EFS and how many user profiles it takes. Yours is promptable, so it has its own answers.

**Tomás:** How is yours set up?

**Priya:** On Claude Platform a non-promptable offering can serve all of its end customers. Most of mine sit under one user profile marked as non-promptable. Three of them store their own safety data and review their own Safety Cases. Those three had to be eligible, and each has a separate profile.

**Tomás:** Then I'll send my requests under the shared one. It's the same product.

**Priya:** You can't. Promptable traffic stays out of a shared user profile even when a single product has both kinds of offering. You need a profile for each end customer, or two for one that serves Claude to its own customers.

**Tomás:** Do I need a new organization as well?

**Priya:** No. We already serve end customers from an external organization, apart from our internal one, and both kinds of offering can share it. If we were on Amazon Bedrock we'd share a separate account, and on Claude Models on Google Cloud (Google managed) a separate project.